**Quieting Claude in ten channels, or in one thread**

An admin who wants Claude Tag to wait for a mention in ten Slack channels makes ten changes, picking **Only when @-mentioned** channel by channel, because no single switch covers a workspace or an organization. DMs are outside the reach of those changes. Someone bothered by just one thread tells Claude so in that thread and leaves the rest of the channel alone. The channel-level control in question is **How Claude participates**.